**Q: In the Claude Agent SDK, what actually decides when my code runs? I've seen both "tools" and "hooks" and can't tell them apart.**

The difference is the trigger. A tool is something the model calls mid-turn, whenever it decides the call is useful, so you can't know in advance when it will happen. A hook is a callback that the SDK itself runs on fixed lifecycle events, such as `UserPromptSubmit`, which fires every time a user message is about to be sent to the model.

Anthropic's Agent SDK workshop (Python) shows both in its guided demo, a company-briefing agent. The model chooses when to call the `save_memory` tool, while the SDK fires the memory hook on each user message with no decision from the model.